A sailing-charter briefing agent is waiting for the skipper's reply when another session records a closed marina. The developer watches the waiting sandbox's folder, and the new note never arrives.

An idle session on self-hosted Claude Managed Agents (beta) receives nothing from its memory store. When the session goes idle, an SDK `EnvironmentWorker` uploads changed files at once, but it neither downloads nor deletes. Syncs otherwise follow sandbox tool calls, so without one nothing more syncs before the final sync.

That final sync happens when the session ends or has been idle for the worker's idle limit, which is 60 seconds unless you change it. Afterward the worker removes the store directories it created. If the agent resumes work sooner, the marina note downloads after a tool call once the sync interval has passed.